A model switch that lasted for just one session, with a separate keypress needed to store a default, was how Claude Code behaved for a range of versions, v2.1.144 through v2.1.152. In those versions, someone who wanted a model saved as the default pressed `d` in the picker, since `/model` affected only the session it ran in. Claude Code now saves the default on `Enter` and uses `s` for a session-only switch.